**Nudging Claude only after it has been silent**

Rather than relying solely on a standing instruction, an agent loop can react to silence as it happens. The loop keeps a tally of tool-calling steps that passed without a note, then sends Claude a turn-scoped system message requesting one. Claude Platform names this approach "Reminding a quiet agent to send progress updates." The notes are progress updates, in beta on models such as Claude Opus 5.6 and Claude Mythos 5.1. With `display: "updates"` and the `thinking-display-updates-2026-08-18` beta, each `thinking` block that has text is an update, which makes the silent steps easy to spot.